Stage 2 of the attack-surface-analysis pipeline in Anthropic's Claude Security plugin receives stage 1's results in a single file. From it, stage 2 learns which pin the claims refer to, which entry points exist, what a default configuration really turns on, and which candidates were confirmed, each summarized in one line with its axis movement. The gate patches, the regression suite regression.patch, summary numbers and still-open items are covered too. Stage 1, Default Attack Surface Reduction, writes that file, and its name is handoff.md.